Usage lags behind trouble in an account, whereas the loss of an internal champion comes ahead of it. For that reason, the mock data of the Account Intelligence Agent in Anthropic's `anthropics/agent-sdk-workshop` ranks "executive sponsor departure" as the number one leading indicator of churn, no matter what the usage metrics show. The playbook holding that entry is named `kb-churn-signals`.